**Q: One of my HubSpot leads has a note where I typed "budget approved." My understanding is that the lead-triage skill only gives credit for that if it reads the note text, and the note count alone won't do it. Have I got that right?**

Yes. The lead-triage skill in Anthropic's Small Business plugin has an urgency dimension worth 0–25 points, and it adds +15 when a note on the lead contains "urgent," "ASAP," "deadline," or "budget approved." That signal requires fetching the note bodies, read from `hs_note_body`. The contact field `num_notes` only says that a note exists, so it cannot fire the +15 by itself. The skill fetches notes for roughly the top 25 leads by provisional score, or for every lead with notes when fewer than 25 have them.